A hotel's recruiting coordinator dreads the meeting that follows each round of interviews. The panelists talk in circles, trade impressions in no order, and often leave without deciding whether to hire.

The interview-prep skill in Anthropic's human-resources plugin (GitHub repository anthropics/knowledge-work-plugins) includes a debrief template among the four components of an interview plan, alongside role competencies, a question bank and a scorecard. The debrief template is a structured format for interviewers to share their findings and make a decision. It therefore covers both things that the coordinator's meetings lack: an organized way to report what each person found, and a decision at the end.

She does not need to design one separately. The skill tells Claude to produce a complete interview kit when a user is preparing to interview candidates, and the debrief template is part of that kit.